Lower latency in long-running agent sessions can come from sending less data per turn. Rather than transmitting the complete conversation history to the Messages API every time, an agent can deliver the conversation a single time and then pass along just the material added since the previous turn. Anthropic built this behavior into the Messages API under the name message threads.